Support tickets for a podcast-editing app describe a pattern: a user logs in on a laptop, and soon the copy on their studio computer can no longer renew its login. The developer suspects a storage bug, but the platform is behaving as designed.

With signing in with Claude, currently a Beta Service, a new sign-in can end the person's earlier tokens, even ones held on another device. This applies when both sign-ins include `offline_access`, the scope that grants a refresh token, and use only sign-in scopes (`openid`, `email`, `profile`, `offline_access`).

The two earlier tokens end at different moments. The old refresh token stops working at the code exchange for the new sign-in, and the old access token follows within a few minutes. The editing app should expect this on the studio computer and offer the login flow again.